Rubrik Code Guardian, according to its Claude Marketplace listing, has Claude review a secure copy of a customer's repositories hosted on GitHub or Azure DevOps. Claude traces how weaknesses in that code connect to one another, following them the way an attacker would. The listing says everything in the review is grounded in the customer's own code, architecture and security context.